**Help: I shipped a new system prompt to our agent in Claude Managed Agents and the answers got worse. What happens to live sessions, and how do I back out?**

Agent versioning covers both concerns. Your update created a new version, and sessions already running on the old version are not broken by it. That is what makes iterating on an agent safe.

For rollback, pin new sessions to the prior version while you debug. If version 3 was the good one, the Python SDK call is:

```python
session = client.beta.sessions.create(
    agent={"type": "agent", "id": agent.id, "version": 3},
    environment_id=environment_id,
)
```

The same pin gives you reproducibility: each session created this way starts from that known-good configuration.